Mariko runs the back office of a small design studio. Her books, staff records and client bills all live in freee, and she wonders whether Claude can work with them through something freee itself stands behind.

The Claude plugin marketplace on claude.com lists a plugin named freee that answers this. It is freee's official plugin, made for working with freee Accounting, HR, Invoice and other freee products. It works with those products through the freee Remote MCP server, and it is described as a skill for operating the freee API via MCP.

To get it, Mariko opens the listing at https://claude.com/marketplace/plugins/freee and selects "Add to Claude", which opens in a new tab. One plugin covers the three product areas she uses: accounting, HR and invoicing.